Several analysts at a market research firm submit bulk survey-summarization jobs to Claude. A developer building an internal dashboard keeps a shared spreadsheet of job IDs, but people forget to update it, and the dashboard misses jobs.

The Message Batches API already keeps this inventory. Each bulk job is a Message Batch, and the list endpoint returns all Message Batches in your Workspace. Its results are paginated, meaning they arrive a page at a time. In the Python SDK you don't need to write paging code, because iterating over the list call fetches further pages when they are needed:

```python
client = anthropic.Anthropic()

# Automatically fetches more pages as needed.
for message_batch in client.messages.batches.list(limit=20):
    print(message_batch)
```

The dashboard can read each batch's `id` and `processing_status` from this loop, so the spreadsheet is no longer needed for jobs in that Workspace.